One week a landscaper's job details come from a recorded call, and the next week from a plan sheet. He wants to review every job the same way before he prices it.

The proposal-builder skill in Anthropic's Small Business plugin has a discovery extraction step, in which Claude pulls the job details out of whatever the owner captured. The output of that step is always the same nine lines, regardless of what came in:

```
Customer:      <who, and who signs>
Wants:         <the job, in their words>
Scope, clear:  <what is definitely in>
Scope, fuzzy:  <what is implied but not stated>
Constraints:   <access, timing, code, site conditions>
Out of scope:  <anything explicitly excluded>
Dates:         <deadlines, start windows>
Budget signal: <anything said about money>
Gaps:          <what is missing and would change the price>
```

Scope is divided between what is definitely included and what is only implied, and explicit exclusions get a line of their own. The landscaper finds the same fields in the same order each time.